A consultant at a marketing agency looks after automated phone agents for many restaurants. This week one new restaurant needs an agent, a closed one no longer does, and a whole group of agents needs the same change, which she does not want to repeat one at a time.

Her agents run on Synthflow, a service for AI voice agents that make and take phone calls, and the Synthflow connector in the Claude marketplace has a tool named for each job. `create_agent` covers the new restaurant, `delete_agent` covers the closed one, and `batch_update_agents_by_filter` is the tool for updating a set of agents chosen by a filter. The connector makes changes on the user's behalf. Because removing an agent is a deletion, it falls under the listing's statement that destructive actions are clearly marked and confirmed.